**Questions and answers on categories and permissions in Anthropic's sales plugin**

*Do the sales plugin's skills contain placeholders such as `~~email`?*
They do not. Many plugins in Anthropic's knowledge-work-plugins repository write `~~category` placeholders into their files, while the sales skills say "the CRM", "email", "the calendar" or "call transcripts". In both styles the skill refers to a category of tool, so any connector in that category works.

*Which products stand behind email, the calendar and chat?*
Gmail and Microsoft 365 (Outlook) are the included servers for `~~email`. The `~~calendar` category has Google Calendar, Calendly and Microsoft 365 (Outlook), and `~~chat` has Slack and Microsoft 365 (Teams). Microsoft 365 thus appears in all three, and it needs organization-level setup.

*Does any other product serve more than one category?*
Apollo does. It is included for sales engagement (`~~sales engagement`) next to Outreach, where Salesloft is the other option. It is also included for data enrichment (`~~data enrichment`) with Clay, ZoomInfo, Lusha and Crunchbase, where Clearbit is the other option.

*Where are a connector's permissions set?*
They are set on the connector itself. Each tool that a connector offers gets one of three settings: allow, ask or block.

*Can a skill exceed those settings?*
According to the plugin's connectors document, `CONNECTORS.md`, the skills never go beyond what the connector's settings permit.